`dataset.json` is the file that stores the Claude-generated evaluation dataset in the Claude Academy course "Claude with Google Cloud's Vertex AI". The Python code below calls `generate_dataset()`, the course function that asks Claude for test tasks, and writes the result with an indent of 2:

```python
dataset = generate_dataset()

with open('dataset.json', 'w') as f:
    json.dump(dataset, f, indent=2)
```

The file is created in the notebook directory, contains all the test cases, and is ready for the next steps of the prompt evaluation.